A developer at a shipping company writes a first log-forwarding script against Claude's Compliance API. A call to `GET /v1/compliance/activities` returns a 404 with only `Not found`, which puzzles him because the URL contains no ID that could be wrong.

A bare `Not found`, naming no resource, means that the request did not authenticate or that the path does not exist. Any endpoint can return it, list endpoints included. He should check that the key is sent in the `x-api-key` header and starts with `sk-ant-api01-` (a Compliance Access Key) or `sk-ant-admin01-` (a Console Admin API key), and then check the path.

The Security posture endpoint, `GET /v1/compliance/organizations/{organization_id}/security_posture`, is an exception. A bare `Not found` from it does not mean that the request failed to authenticate.